**A colleague who uses Python told me that Claude's tool runner always executes the function, whatever you do in the loop. Does that hold for the Java SDK too?**

It doesn't. Your colleague is describing Python, where appending messages to the runner leaves the function running. The Java SDK's tool runner (beta) supports an effective take-over, which is the name for denying a call from the loop. Look at the tool call in the message the runner yields, then call `runner.setNextParams(...)` so that you send the assistant message and a `tool_result` for every call yourself. The tool function then does not run.

Limit the number of turns when you do this. For human-in-the-loop approval in general, a manual loop is the recommended approach, and a check inside the tool's function works in every SDK.